**Installs work, the weather feed does not**

An agent behind a kite-surfing forecast site downloads its plotting libraries without trouble, yet its script cannot connect to the site's wind-data service. The agent runs on Claude Managed Agents (beta, header `managed-agents-2026-04-01`) in a cloud environment, the sandbox configuration for its sessions, which was created with `"networking": {"type": "limited", "allow_package_managers": True}`.

That setting lets the sandbox reach the package registries and code hosts, which explains the successful installs. Any other host has to be added to `allowed_hosts`. This Python call creates an environment that covers both needs, with `api.example.com` standing in for the wind-data host:

```python
environment = client.beta.environments.create(
    name="wind-forecast",
    config={
        "type": "cloud",
        "networking": {
            "type": "limited",
            "allowed_hosts": ["api.example.com"],
            "allow_package_managers": True,
        },
    },
)
```